Senior engineers at an online retailer spend their mornings signing off on routine changes, while the risky ones sit in the same line. The head of engineering wants routine work cleared automatically and risky work held for specific people, under rules the team writes itself.

Claude Approvals, a beta agent in Anthropic's Claude Ship, applies an approval policy that the team writes as a file in its repo. Where the policy allows it, Claude can approve routine changes. Riskier ones can wait for the people the team names.

The team makes the decisions, and it records them in the policy file. That file says which changes need a person, how many, and whether Claude's approval counts. The head of engineering settles those three questions with her team and writes the answers into the repo's policy file.